**In our data-migration agent I planned to have the "advisor" Claude model review every single step the executor takes. That's its job, right?**

That is broader than the role the pattern gives it. In a multimodel Claude setup built from an executor and an advisor, the advisor receives the hard decisions that the executor escalates. The executor is the model working through the migration, and it turns to the advisor when it hits a difficult call, such as how to reconcile two conflicting schemas. This fits the purpose of a multimodel strategy on Claude Platform, which pairs a lower-cost model with a frontier model so that most tokens are billed at the lower rate. Build your handoff around hard decisions, and let the executor handle the ordinary steps.